Supporting quotations that link back to where they originate are one result Claude can return when working with US case law. Analyzing cases and examining their reasoning belong to the same set of capabilities. The plugin that enables this work is Midpage Legal Research, which is listed in the Claude marketplace and needs a Midpage account.